Mei manages the laptops of a design studio whose front-end staff do their coding work in the Claude Desktop app. Saved conversations take up disk space, and she wants old ones to expire after a period that she chooses, without asking each person to tidy up by hand.

Transcripts from Claude Desktop's Code tab have their own setting. `desktopSessionCleanupPeriodDays` sets an age limit for them, a transcript being the stored record of a session's conversation. The setting goes in user settings or managed settings, so Mei can put it in managed settings, and an individual designer could put it in their user settings.

It is a different key from `cleanupPeriodDays`, which goes in `settings.json` and changes Claude Code's default 30-day transcript retention. For an age limit on Code tab transcripts, Mei needs `desktopSessionCleanupPeriodDays`.